**Mismatched timeout defaults between Zoom Probe SDK docs and sample**

A developer who compares a Zoom Probe SDK documentation snippet with a snippet from the `zoom/probesdk-web` sample will find that the two do not agree on a timeout default. This discrepancy was reported by the Zoom plugin for Claude, a partner-built plugin in anthropics/knowledge-work-plugins, whose Probe SDK skill validated the sample and noted where it departs from the docs. The setting whose example defaults differ is `connectTimeout`.